**"Couldn’t reach login.microsoftonline.com through your organization’s proxy"**

This sign-in error from the local Microsoft 365 connector in Claude Desktop on 3P points at the proxy that the `egressProxyPacUrl` script names for `login.microsoftonline.com`. It has four possible causes: the proxy is unreachable, it blocks the host, it requires a sign-in, or it presents a certificate that the connector doesn't trust. The fix is to correct the problem at the proxy or to have the script bypass the proxy.